The readers of Claude Haiku 5.5's `thinking` blocks, apart from the model itself, come in three pairs: Claude Opus 5.5 and Claude Sonnet 5.5, Claude Opus 5.6 and Claude Sonnet 5.6, and Claude Fable 5.2 and Claude Mythos 5.2. No other model reads them. If a Claude Haiku 5.5 conversation moves elsewhere, the Claude API omits those blocks for that request with reason `model_binding_mismatch`, so the reasoning goes unused while the request itself succeeds.